# Partner Update and Customer Update Compared

The `stakeholder-update` skill belongs to Anthropic's product-management plugin, published in the GitHub repository anthropics/knowledge-work-plugins. It generates status updates tailored to an audience, and two of its templates address readers outside the product team. Each template has four parts.

| | Cross-functional partner update | Customer / external update |
|---|---|---|
| Readers | Design, marketing, sales, support | Customers |
| What they want | What is coming that affects them, what they need to prepare for, how to give input | What is new, what is coming, how it benefits them, how to get started |
| Part 1 | What's coming | What's new: the benefit in customer terms, plus how to use it |
| Part 2 | What we need from you: a specific ask, its context and a date | Coming soon: expected timing and why it matters |
| Part 3 | Decisions made, with the effect on the partner's team | Known issues: status, and a workaround if available |
| Part 4 | Open for input | Feedback |

The partner template makes requests of its readers and attaches a date to each one. The customer template has no such part; it closes by explaining how to share feedback or request features.

Customer updates also come with writing advice. The skill rules out internal jargon, ticket numbers and technical implementation details, and it wants every item framed around what the customer can now do, not what the team built. On timing, the skill asks for honesty without overcommitment, holding that "Later this quarter" is better than a date the team might miss. A known issue belongs in the update only when two conditions both hold: the issue affects customers, and a resolution plan exists.